**I'm new to using Claude Code with AWS credentials. If `awsCredentialExport` never finishes, will Claude Code just sit there indefinitely?**

Not from version 2.1.332 onward. Claude Code 2.1.332 changed `awsCredentialExport` to time out after 10 minutes. Before that change it had no such limit and would wait forever. In practice, a credential export that stalls on 2.1.332 ends at the 10-minute mark instead of hanging, and an export that needs longer than 10 minutes to complete will also reach that timeout.